Continue in cloud, a Code feature in Claude Desktop, changed for public repositories in v20.24353.0 (2027-01-05). Claude started in the cloud from what is on GitHub, so the user's uncommitted changes and unpushed commits were not included. Anything Claude needs has to be pushed before using Continue in cloud on a public repository.